Jentic contrasts itself with other connectors in its Claude marketplace listing. The wording is: "Every other connector adds a single integration. This one adds the ability to find thousands." This comparison is Jentic's own claim, and it rests on Jentic's function of searching more than 10,000 APIs from inside Claude.